**Briefing: the RailCore plugin for Claude**

*What it is.* RailCore is a plugin in the Claude marketplace that brings live Indian Railways answers into Claude. Its developer carries the same name as the product: the listing says "Made by RailCore".

*What it covers.* According to its listing, the plugin answers questions about train running status, station boards, trains between stations, seats, fares, coach position and PNR status. It also offers saved trips and alerts.

*How it is built.* The plugin connects to the RailCore server and adds three skills, each aimed at a different part of rail travel. The skill for planning a journey is plan-train-journey, the skill for the day of travel is travel-day, and the skill for tracking a trip is track-my-trip.

*Where planning starts.* The plan-train-journey skill works out an Indian Railways train journey between two places on a date, using RailCore. Its description names the requests it is intended for, among them a question about which train to take and a question about how to travel by train from one Indian city or station to another.

*How it is listed.* The Claude marketplace places RailCore in two categories, Travel and Trips. Its developer tier is Verified. In the marketplace's words, "Verified plugins come from developers whose identity Anthropic has verified."